# Worked example: two close results in a trade-study memo

The trade-study-report skill in the Claude for Manufacturing plugin supplies sample wording for two situations in which a simple ranking would mislead a reviewer.

**Case 1: the winner flips.** A flip is the point at which changing the criterion weights hands first place to another option. A memo could report only "Option A wins, 6.8 to 6.5," but those totals do not show how much trust the result deserves. The skill has Claude name the specific weighting instead:

> "Option A wins at the stated weighting — cost 30%, mass 25%. It also wins everywhere cost stays above 27%. Below that, Option B takes it. The two are separated by 0.03 on the weighted total at the stated weighting, which is inside the flip zone, not clear of it."

The numbers matter because the skill regards a ranking that survives only at the exact typed weights as an artifact of those weights, not a finding. The sensitivity analysis reveals which of the two the memo is reporting.

**Case 2: two options sit within noise.** Here the totals are closer than the precision of the scores justifies, as with a 6.8 against a 6.7 built from inputs good to one decimal place. Claude is told to say so explicitly and not present a false winner:

> "Options B and C separate by 0.1 on a scale where the individual scores are only confident to about 0.3. That is not a distinguishable result. The recommendation below is based on [stated reason beyond the score], not on B's marginally higher total."

Two rows that differ inside their own noise floor are, according to the skill, "technically ordered and practically meaningless." It judges a clean win claimed on that basis to be worse than admitting a toss-up.